Every new hire at Kwame's game studio receives a wiki page of commands for connecting Claude Code to the team's tools. People skip steps, the page goes stale, and two developers on the same repository end up with different tools.

Project scope replaces the wiki page. In Claude Code, an MCP server (a connection to an external tool or data source) added with `--scope project` is stored in a `.mcp.json` file in the project's root directory. It loads only in that project.

The sharing happens through version control. Once Kwame checks `.mcp.json` in, everyone on the team gets the same MCP tools and services along with the code. Local and user scope can't do this, since both keep their configuration privately in `~/.claude.json`.

Teammates should expect one extra step: in interactive sessions, Claude Code asks for approval before using servers from `.mcp.json`.